Extending a Data Subject Access Request (DSAR) on the very day it is due looks bad, so a team that foresees needing extra time should tell the requester "we need more time" with plenty of room before the first deadline arrives. That recommendation is part of the deadline management guidance in the dsar-response skill, found in the privacy-legal plugin of Anthropic's claude-for-legal repository.